A food-truck business with several sites has just signed with Amara's firm, and she knows almost nothing about how its card-and-cash system is arranged. She would like to see the shape of it without touching anything.

The Numbers Game – Square plugin for Claude offers one read-only look at a new Square account to get it ready to book. That look covers four things: the account's locations, its catalog categories together with 30 days of sales, its payout destinations, and the ledger accounts that still have to be mapped. Because it is read-only, Amara can ask Claude for it on day one without changing anything. She comes away knowing where the business sells, what it sold by category over 30 days, where Square sends its payouts, and which mappings remain.